**Scraps of old output that vanish when the window is resized**

Priya writes payroll software in Windows Terminal. While Claude Code streams tool output, pieces of earlier lines stay on screen, and dragging the window edge wipes them away. She suspects her font.

The cause is how fullscreen rendering, a research preview mode of the Claude Code CLI, draws the screen. It transmits only the cells that changed since the previous frame. Some terminals, most commonly Windows Terminal and other ConPTY-backed hosts, coalesce these positioned writes incorrectly, so fragments of earlier output remain until the window is resized.

The fix is to make Claude Code repaint every cell on every frame. In PowerShell, Priya runs:

```powershell
$env:CLAUDE_CODE_ALT_SCREEN_FULL_REPAINT = "1"
claude
```